`is Anthropic-hosted and doesn't support local OAuth` is the error Claude Code shows when you add the URL of the Anthropic-hosted Microsoft 365, Gmail, or Google Calendar connector with `claude mcp add` or in `.mcp.json` and then try to sign in. These connectors have to be connected at claude.ai/customize/connectors. Delete your own entry first:

```bash
claude mcp remove <name>
```

Once the entry is gone and the service is connected on claude.ai, Claude Code, logged in with a claude.ai subscription, shows the connector automatically.